Putting a beta parameter in the JSON body is only part of using a beta feature on the Claude API. The raw HTTP request also has to state the feature's ID in a header, and this is a requirement for every beta feature. The `fallbacks` parameter on Claude Fable 5.2 illustrates the pairing: the body holds `fallbacks`, while an ID such as `server-side-fallback-2026-07-01` is sent among the headers. The header that accepts these IDs is `anthropic-beta`.